Someone newer to Go asks: "When my handler turns down a tool call from Claude, it still has to return two values. What goes in the first one if there's no result, and where does the reason go?"

Return an empty content union first and put the reason in the error. With the Go SDK's tool runner (beta), these lines sit at the top of the handler, before any work happens:

```go
if !approved(input.To) {
    return anthropic.BetaToolResultBlockParamContentUnion{}, fmt.Errorf("denied by the user: %s", input.To)
}
```

Here `input.To` is the recipient from the tool's input struct, and `approved` is a check you write yourself. The bare `{}` leaves the union empty, while `fmt.Errorf` explains the denial. Claude receives the error as a `tool_result` with `is_error: true`. Write `approved` to be safe in parallel, as one turn's handlers run concurrently.